**Isn't dropping a key from `required` the standard way to handle gaps?**

*After years of writing JSON Schema, I leave sometimes-missing fields out of `required`. Job ads don't always state a salary, so `salary` is optional in my `claude-sonnet-5-6` extraction. Any reason to do it differently?*

Yes. In Claude structured outputs, an optional property is an unreliable signal for missing data. Claude, including `claude-sonnet-5-6`, might skip an optional property even when the input has a value for it, so an absent `salary` key doesn't tell you that the ad named no salary.

The recommended design is a required property that allows `null`. Both parts matter: if `salary` is required but can't be `null`, Claude might make up a figure for an ad that gives none.